**Briefing: the CWC Makers plugin**

CWC Makers is a plugin listed in the Claude marketplace. It prepares one piece of hardware, the Code-with-Claude Makers Cardputer, which is an M5Stack Cardputer-Adv. The marketplace listing describes the plugin's purpose as "Seamless onboarding for the Code-with-Claude Makers Cardputer," and the whole onboarding process runs from a single command:

```
/maker-setup
```

According to the listing, that command does three jobs. It clones the build-with-claude repo, meaning it makes a copy of that code repository. It flashes UIFlow firmware, meaning it writes the device's low-level software onto the hardware. It also installs the Claude Buddy app bundle on the device.

The starting condition matters. The listing describes `/maker-setup` as acting on a freshly plugged-in M5Stack Cardputer-Adv, so the intended situation is a Cardputer that has just been connected and is waiting to be set up.

Two further details appear on the CWC Makers marketplace page at claude.com/marketplace/plugins/cwc-makers. The page offers a "View source" link for the plugin's source, and it showed an install count of 731.

In summary, CWC Makers pairs one device, the Cardputer-Adv, with one command, `/maker-setup`, which handles the repository, the firmware and the app bundle together.